**Minimum contents of an `InputRequiredResult`**

`InputRequiredResult`, the MCP 2026-07-28 response meaning that more input is needed, has two fields that are each optional: `inputRequests`, a map of requests for the client to fulfill, and `requestState`, an opaque string for the server. A server MUST include at least one of them in every such response. It can send either field alone or both together. This response meets the rule with `requestState` only:

```json
{
  "jsonrpc": "2.0",
  "id": 1,
  "result": {
    "resultType": "input_required",
    "requestState": "AEAD-protected blob"
  }
}
```